Every night a cloud task updates dependencies for the open-source library that Greta maintains. Some mornings there was no result, and she had to dig around to learn whether the job had broken, been skipped or stalled on a question.

Scheduled tasks in Claude Code on the web got clearer status in version 2.1.334 (December 1, 2026). The list of tasks could say that a cloud task's last run failed, didn't run or needed input. History could say why a run failed. Most cloud runs, though not all, linked back to their task. A task's page also labeled a connector that needed connecting or had been removed.

Greta's morning check starts with the list for the last run's state. After a failure she opens History for the reason, and she looks at the task's page for a connector label.